**How the judge works in the Claude Cookbook RAG evaluation**

Retrieval Augmented Generation (RAG) lets Claude answer from a knowledge base. The Claude Cookbook guide on RAG, published July 2, 2024, measures the retrieval pipeline and end-to-end performance separately. For the end-to-end measure, a judge model reads the Generated Answer that the RAG system produced and compares it with a reference, the Correct Answer. The recorded run used Claude 3 Haiku for generation and Claude 3.5 Sonnet as the judge.

Each verdict has the same shape: an explanation, then a true or false value, both inside `<content>` tags.

```
<content>
<explanation>The Generated Answer is correct. ...</explanation>
<is_correct>true</is_correct>
</content>
```

Claude 3.5 Sonnet graded on substance in that run. Different wording, different formatting or extra detail did not count against an answer, provided nothing critical was missing or contradicted. A critical factual error did make an answer incorrect.

One question about AWS credentials shows where the line fell. The reference named two main ways to authenticate: providing the AWS access key and secret key directly, optionally with `aws_session_token`, or using the default AWS credential providers such as the `~/.aws/credentials` file or environment variables. The judge noted that the reference mentioned the optional session token and was worded differently, called these minor details, and passed the answer because both methods were present.

The evaluation covers 100 questions and reports running accuracy along the way, in lines such as `Processed 30/100 questions. Current Accuracy: 0.6000`. Questions took about 5 to 6 seconds each in the recorded run, so a full pass lasts several minutes. Re-running on current models will produce different absolute values.